The Claude Code GitHub Action, used in a workflow as `anthropics/claude-code-action`, answers where it was asked. When an `@claude` mention in an issue comment or pull request comment triggers it, Claude posts its reply as a comment on that same issue or pull request. This is the result to expect when testing a setup that runs through Amazon Bedrock, Google Cloud's Agent Platform, or Microsoft Foundry.